**Q: I figured the instrument-data-to-allotrope skill spots a NanoDrop export by its file name. Is that how it works?**

That isn't the documented method. The skill, which is included in the Bio-Research plugin in Anthropic's knowledge-work-plugins repository, attempts to identify the instrument type from the contents of the file. For Thermo Fisher NanoDrop spectrophotometer data, its auto-detection pattern is a set of column headers: "Sample Name", "Nucleic Acid Conc.", "A260" and "A280". The pattern also includes columns for the 260/280 and 260/230 ratios. The skill's reference gives this pattern under the single heading NanoDrop, while its native parser list names three models separately: NanoDrop One, NanoDrop Eight and NanoDrop 8000.